Requests to Zoom Mail API endpoints are made against `https://api.zoom.us/v2`, which is the base URL. To check an endpoint against its canonical OpenAPI definition, a developer opens the JSON at `https://developers.zoom.us/api-hub/mail/methods/endpoints.json`. Both addresses are recorded in `references/mail.md`, the Mail reference that ships in the rest-api skill of the partner-built Zoom plugin for Claude in Anthropic's knowledge-work-plugins repository.